Re-sending invitations or removing and re-adding each person's seat is unnecessary when Anthropic retires an organization's Standard and Premium seats. Each existing seat becomes a usage-based Claude Enterprise seat where it stands, so the answer to whether admins must reissue seats is no. This in-place conversion is how the Claude Enterprise seat migration works.